**Billing connections work fine in our app. Now we're adding sign-in through Claude Platform OAuth. Can I assume every general endpoint and parameter rule carries over?**

Not every one. Sign-in requests in Claude Platform OAuth (beta) have a reference of their own, titled "Sign-in scopes, tokens, and claims." You use it in addition to the general OAuth endpoints and parameters, and wherever the two differ, the sign-in rules win.

In practice, start from the general values you already know from the billing work, then compare your sign-in request with the sign-in reference before reusing any code. If a value there conflicts with what your billing flow sends or expects, follow the sign-in version for sign-in requests.